SEP-2243, the Model Context Protocol (MCP) proposal on Streamable HTTP headers (created 2026-02-04, Final), recommends logging when a client rejects a tool definition for an invalid `x-mcp-header` value. That annotation marks a tool parameter for mirroring into an HTTP header. The client SHOULD log a warning, and the warning should include the tool name and the reason for rejection. Logging is a SHOULD, while excluding the tool from `tools/list` is a MUST. The SEP is a historical record, with authoritative requirements in the current MCP specification.